A hook callback in the Claude Agent SDK for Python can fail in three ways: it raises, it returns `None`, or it returns a value that the CLI rejects. By default such a failure counts as no decision, which corresponds to the value `"continue"`. To have a failed hook block the action instead, a developer sets `on_failure="block"` on the `HookMatcher`, an option introduced in SDK version 0.2.177. The CLI must be new enough to support it; with an older CLI, that setting makes the connection raise `CLIConnectionError`.

```python
matcher = HookMatcher(on_failure="block")  # the default is "continue"
```